A Claude Code hook that never fires on an event such as `Stop` or `SessionStart` may have an unsupported filter on its handler. Filtering by tool name and arguments together is limited to `PreSkillShellCommand`, `PermissionDenied`, `PermissionRequest`, `PostToolUseFailure`, `PostToolUse` and `PreToolUse`. That filter is the `if` field, written with a value like `"Bash(git *)"`, and its presence on an event outside this list keeps the hook from running.